**"Could not find glib-2.0"**

"Could not find glib-2.0" is a CMake error that can appear when building a project with the Zoom Video SDK for Linux. The build-errors guide in the Zoom plugin, a partner-built Claude plugin in Anthropic's knowledge-work-plugins repository, lists it among its CMake errors and gives a one-line fix, which installs the GLib development package:

```bash
sudo apt install -y libglib2.0-dev
```